Sub-agents are how Claude Opus 5.5 handles longer-running analysis of a complex financial plan without hitting context limits. When a plan has many accounts, tax considerations and interdependent variables, Claude spins up sub-agents, each a helper that takes on part of the work, to model different scenarios in parallel. Claude then synthesizes their results.